`disableCommandPluginSources` is a managed-only Claude Code key that, when `true`, blocks `command` plugin sources. It also blocks marketplace `headersHelper` commands, except for a marketplace that managed settings themselves declare. When unset, it follows `allowManagedHooksOnly`. The key requires Claude Code v2.1.229 or later, and the `headersHelper` block requires v2.1.238 or later.

```json
{
  "disableCommandPluginSources": true
}
```